Before signing off a design choice, a chief engineer wants to know two things: whether everything the team asked to vary was really tried, and whether an engineer agreed to the number of designs beforehand. Two fields in the variant manifest of the claude-for-manufacturing plugin (GitHub repository anthropics/claude-plugins-official) cover this. The manifest is the list of design variants that the `trade-study-report` skill compares.

`requested_not_driving`, inside `parametric_check`, names parameters the engineer wanted to vary that are not driving dimensions in the model:

```yaml
requested_not_driving: ["hole_pattern"]
```

When it is non-empty, the contract has `trade-study-report` state that part of the requested design space was not explored. `variant_count_confirmed` records whether the engineer approved the count before generation. When it is false, the skill notes that the variant set was not confirmed with the engineer.